# Questions from a server author using the MCP Inspector CLI

*The author is building a stdio Model Context Protocol (MCP) server and testing it with `mcp-inspector --cli`.*

**How do I try out my prompts?**
Run `prompts/list` first, which needs no other flags. To fetch one prompt, use `prompts/get` with the required `--prompt-name`, adding `--prompt-args` if the prompt takes arguments.

```bash
mcp-inspector --cli node build/index.js --method prompts/list
mcp-inspector --cli node build/index.js --method prompts/get \
  --prompt-name "$PROMPT_NAME" --prompt-args price=1.50
```

**Can I set my server's log level from the CLI?**
Only if the connection uses the legacy protocol era. There, `logging/setLevel` with the required `--log-level` does it. Modern servers do not use that method and opt in per request.

**My server has command-line flags of its own. What happens to them?**
When the target is an ad-hoc stdio command, meaning one written directly in the invocation, the CLI hands any flag it does not define to that server command.

**Then what happens if I mistype an Inspector flag?**
It gets forwarded like any other unknown flag. If it looks like a misspelling of a real option, stderr carries a notice such as `warning: --tool-agr was passed to the server; did you mean --tool-arg?`. The run is not stopped, so read stderr when a result looks wrong.

**I need to test elicitation. Is this the right client?**
Elicitation, like tasks and subscriptions, is a flow that spans one session. The mcpdo connection client suits it better, because it connects once and leaves the connection open from command to command. The same advice holds for any series of commands aimed at one server.